False positives from a vulnerability scan waste the time of the analysts who look into them. Anthropic says it reduces them, and gets more real issues reported, by having Claude challenge its own results before any finding is surfaced. This step is called an adversarial verification pass, and it applies to every finding in Claude Security, the Anthropic product whose scans run on Claude Mythos 5.1.